**`file_utils` helpers for downloading skill output**

`file_utils` is the Python module that the Claude Cookbook notebook "Building custom Skills for Claude" (October 15, 2025) uses to fetch files Claude generated with a skill. It is the notebook's own utility module, not part of the Anthropic SDK. `extract_file_ids` looks for file IDs in the response. When some are found, `download_all_files` downloads them to an output directory with a given prefix, and `print_download_summary` reports the results.

```python
from file_utils import download_all_files, extract_file_ids, print_download_summary

# response: result of client.beta.messages.create(...); OUTPUT_DIR: a Path
file_ids = extract_file_ids(response)
if file_ids:
    results = download_all_files(
        client, response, output_dir=str(OUTPUT_DIR), prefix="dcf_model_"
    )
    print_download_summary(results)
```